**Setting is back on, so why can't my agent see the mockups?**

*Our admin disabled URL media for an afternoon, then restored it. My long-running Claude Managed Agents session had linked design mockups from that morning, well before the change. I figured those were safe.*

Earlier files aren't exempt. Once **Allow images and PDFs by URL** goes off, an agent in a Claude Managed Agents session keeps working without any image or PDF that has a `url` source, and that covers files sent before the admin made the change.

Switching the setting on again doesn't return what was dropped. Send the mockups once more in a new message. Base64-encoded and `file_id` sources keep working while the setting is off, so files sent either of those ways aren't affected by it.